**Q: Which Helm value controls how many tunnel clients the new install adds, and what goes wrong if I overshoot? This is for a certificate option change on a Claude Enterprise MCP tunnel.**

The value is `gateway.replicaCount`. Choose it for the second install so that all installs together total at most three tunnel clients. A tunnel client is a pod or a host, and the count covers the old install, the new install and any added hosts, since both installs count while they overlap. If the total goes above three, one client can be refused. As an example, a default install has two clients, so a second install beside it uses `1`. When three already run, lower one install's count and apply that change first.